**From a rocket reaction to commits on agent-runtime**

A rocket reaction on a GitHub issue was what set the autonomous coding agent in motion: issue-poller led to the agent-builder workflow, which triggered the agent. An AgentCore container (AWS Bedrock AgentCore) started up, cloned the repo and ran the Claude SDK against Bedrock. The agent wrote code, committed it to the `agent-runtime` branch and pushed it through a post-commit hook. As of 2026-02-26, this end-to-end chain was reported as fully operational by the CLAUDE.md file in riv2025-long-horizon-coding-agent-demo, Anthropic's repository for the AWS re:Invent 2025 demo, which is archived and no longer maintained.